**Can I reuse saved page cursors after switching to `agent-memory-2026-07-22`?**

*Our job stores its cursor while paging through a Claude Managed Agents memory store. If resuming breaks, I might just stay on `managed-agents-2026-04-01` to keep the old listing behavior.*

The cursors won't transfer. A page cursor from `GET /v1/memory_stores/{memory_store_id}/memories` that was issued without the `agent-memory-2026-07-22` beta header is not valid with it, so begin again from the first page when you adopt the header. Staying on the older header doesn't preserve the earlier behavior either. From July 22, 2026, `managed-agents-2026-04-01` follows the same list rules, including server-defined ordering, `depth` limited to `0`, `1`, or omitted, and `path_prefix` ending in `/`.